`--force` is the flag of Claude Code's `/reload-plugins` command, which applies pending plugin changes to a running session. With the flag present, the reload goes ahead even in cases where it would invalidate the prompt cache. The dashes are optional, because the bare word `force` is accepted as well. These two lines do the same thing:

```text
/reload-plugins --force
/reload-plugins force
```